Ines, a QA engineer, keeps a log of every failure her team sees in Claude Code. One entry puzzles her: a complaint about the request that does not look like a reply from any server. She had assumed that every such message was the API turning something down.

Claude Code has a group of failures called request errors, and they concern the content of what you send. Most of them come back from the API after it has rejected the request. A few, however, are produced locally by Claude Code before any request is sent. So Ines should not treat every request error as an API response. In both cases the place to look is the request itself. `Prompt is too long` is one member of the group: it means the conversation plus attached files exceeds the model's context window.